Priya maintains an IDE plugin, and every remote MCP server her users add starts with someone pasting a transport URL and guessing which protocol version will work. She wants a document her plugin can read before it opens any connection.

MCP Server Cards fit this need. A card is a publicly accessible, read-only metadata document served over HTTP. It tells a client that a remote Model Context Protocol server exists, where to connect, and which transports and protocol versions it supports. The recommended location is `<streamable-http-url>/server-card`.

The optional extension was chartered by SEP-2127, an Extensions Track proposal created 2026-01-21. That proposal is now Final and kept as a historical record, so later protocol changes do not appear in it. Priya should build against the current, versioned extension specification.